# How to Check Memory Tool Inputs in Python Before Touching Storage

A handler for Claude's memory tool (type `memory_20250818`) receives each request as the `input` of a `tool_use` block. The `command` field names the operation, and the other fields depend on it. A short check at the top of the handler catches incomplete input and attacks on the root directory.

```python
REQUIRED = {
    "create": ["path", "file_text"],
    "str_replace": ["path", "old_str"],
    "insert": ["path", "insert_line", "insert_text"],
    "delete": ["path"],
    "rename": ["old_path", "new_path"],
}

def precheck(inp):
    cmd = inp["command"]
    for field in REQUIRED.get(cmd, []):
        if field not in inp:
            return f"Error: {cmd} needs {field}"
    source = {"delete": "path", "rename": "old_path"}.get(cmd)
    if source and inp[source].rstrip("/") == "/memories":
        return f"Error: cannot {cmd} /memories"
    return None
```

The two error strings here are this example's own wording. The root comparison assumes that paths were already resolved to canonical form and confirmed to lie inside `/memories`.

1. **Leave `new_str` off the required list.** When `str_replace` omits it, `old_str` is removed with no replacement, so read it as `inp.get("new_str", "")`.
2. **Don't look for `path` in `rename`.** That command renames or moves files and directories by using `old_path` and `new_path`.
3. **Guard the root.** Claude's tool description says that it cannot delete or rename `/memories`, so refuse a `delete` with that `path` and a `rename` with that `old_path`.
4. **Check `insert_line` after loading the file.** The text is placed after that line: `2` means below line 2, and `0` means the very top. For a value outside the range, the recommended message is ``"Error: Invalid `insert_line` parameter: {insert_line}. It should be within the range of lines of the file: [0, {n_lines}]"``.